Wildcard hosts and path patterns adjust what a Claude Tag domain entry matches. A domain entry is a rule in a Bundle that allows or blocks Claude's requests to named hosts. A wildcard host makes it match subdomains. Path patterns, held in the `path_patterns` field of the entry's `match` object, limit it to some paths. Claude Enterprise organizations create such entries through the Claude Tag API, which is in beta.